**Skill hot-reload in Claude Code 2.1.0**

Automatic skill hot-reload, introduced in Claude Code 2.1.0, makes skills that are created or modified in `~/.claude/skills` or `.claude/skills` available immediately, without restarting the session. The release also made skills from `/skills/` directories visible in the slash command menu by default. A skill can opt out of that visibility with this line in its frontmatter:

```yaml
user-invocable: false
```